A theater company added a second machine for its box-office assistant ahead of the festival season, and that machine has lost its certificate. The developer remembers the command that produced one on the original machine and is about to run it here.

On a Claude Enterprise MCP tunnel deployed with Docker Compose, that command is setup, and it belongs only on the first host. Run on an added host, setup can add a second certificate authority (CA) to the tunnel and replace that host's certificate.

The added host recovers by copying the certificate from the first host. This holds both when `data/` is restored from a backup and when it is rebuilt without one. The exception is an install that uses your own server certificate, where the current certificate is copied in directly. Afterward, the developer creates both containers again.